The founder of a design studio is retiring. Her business partner, an Owner on the studio's Claude Team plan, wants to take over the top role on the account and get a copy of the organization's data. He expects his role to be enough, since he already pays invoices and changes people's roles. Both requests are out of his reach. On Claude Team and Enterprise plans, only the Primary Owner can request data exports and request Primary Ownership transfers; Owners, Admins and Users cannot. If the founder is the Primary Owner, she is the one who has to make both requests, so the partner should arrange them with her before she leaves. He can confirm who holds the role in Settings > Account, as each organization has only one Primary Owner.